AMOS, PayPal's Account Management Operating System built on Claude, cut report prep time to 5–10 minutes, according to the PayPal case study on claude.com. It also surfaced weekly merchant growth signals, some of which had previously gone undetected. The study said this freed account managers to spend more time with merchants.